**Tidying helper threads is the server's job**

A developer of a code migration tool notices dozens of helper conversations piling up in a session during a large refactor. He writes a loop that archives each one as it goes quiet, and the loop mostly logs 400 errors.

Those helpers are session threads created for a workflow run in Claude Managed Agents (beta). A run is the execution of a program that the agent wrote to run many agents, and the server creates its threads as needed. A request to archive one of them returns 400 with `error.details.error_code: "workflow_run_open"` while the run is open, whether it is running or idle. The exception is a thread that the server has already archived.

The loop can be deleted, since the server archives a run's threads itself and the client has nothing to do. Archived threads remain in the session's thread list with the status `terminated`.